**Who asked, who approved, and when**

To tell the requester apart from the approver on an approved request for a higher spend limit, read two different fields. In the example approval response of the Claude Enterprise Admin API, the member who asked is described by `user_id`, `name` and `email_address` under `actor`, with type `user_actor`. The resolver is an API key, shown under `resolved_by` as a `scoped_api_key_actor` whose `scoped_api_key_id` begins `apikey_`. A timestamp fills `resolved_at`, while `spend_summary` comes back null in that example. The API is a public beta limited to Enterprise plans with usage credits on.